**Someone on my team said the Atlassian connector for Claude is just Atlassian's Rovo MCP Server. Is that right?**

Yes. The Atlassian connector in the Claude marketplace is Atlassian's Rovo MCP Server, the server that supplies Claude with tools for working in Atlassian apps. Its listing describes it as enabling "secure, permission-aware access to Jira, Confluence, Loom, Bitbucket and more." The same description names three kinds of work that the server supports: summarization, creation and multi-step actions. "Permission-aware" matches another statement in the listing, which says that every action runs with the user's existing Atlassian permissions.